`managed-agents-2026-04-01` is the beta header that applies to skills in Claude Managed Agents. Skills are filesystem-based resources that add domain expertise to an agent, and the feature's status is beta. Four platforms offer it, each at beta level: the Claude API, Amazon Bedrock, Claude Platform on AWS, and Claude Models on Google Cloud (Anthropic managed).